**Authorization in the Zoom Cobrowse SDK**

The Cobrowse SDK authorization reference belongs to the partner-built Zoom plugin for Claude, kept in Anthropic's knowledge-work-plugins GitHub repository. It describes JWT (JSON Web Token) authentication for Zoom Cobrowse sessions. According to the reference, both participants need a JWT: the customer, who shares a browser, and the agent, the support staff member who views the session. The tokens are generated server-side.